**Verifying a flagged cell before accepting an edit in Excel**

Before an analyst approves a change that Claude proposes to a workbook, the formula and the inputs behind the cell in question deserve a check. Reaching that cell takes one click. In the sidebar of Claude for Excel, a flagged reference such as FCCR!D14 works as a jump target, and Excel moves to the cell when the reference is clicked. The analyst inspects it first and agrees to the change only afterward.